One clause in a cloud supplier's contract lets it hand work to any other company it likes, without telling the customer. A vendor manager is uneasy and asks what to push back with.

Anthropic's compliance-check skill, in its legal plugin, treats this as a common issue in Data Processing Agreements (DPAs). It flags blanket sub-processor authorization without notification as a loss of control over the processing chain. Its standard position is to require notification with a right to object.

The skill's checklist looks for four sub-processor terms: a written authorization requirement, either general or specific; if the authorization is general, notification of changes with an opportunity to object; sub-processors bound by the same obligations through a written agreement; and the processor remaining liable for sub-processor performance. The manager takes these to counsel, since the skill does not provide legal advice.